A treadmill manufacturer generates assembly manuals with Claude from a packaged folder of instructions. In the summary line of the folder's header, an engineer pasted a 1,500-character overview wrapped in `<usage>` tags. A colleague suggests blanking the line instead.

Neither version meets the requirements for a custom Agent Skill on Claude Platform. The summary line is the `description` field in the YAML frontmatter of `SKILL.md`, the file at the top of every Skill bundle, and three rules apply to it. It must not be empty, which rules out the colleague's idea. It must contain no XML tags, so `<usage>` has to go. And it holds a maximum of 1,024 characters, so the overview needs cutting.

A short plain sentence satisfies all three:

```yaml
description: Drafts treadmill assembly manuals from a parts list.
```